**Q: I build front ends with shadcn/ui most days and I'm wondering about the Shadcn UI plugin for Claude. My understanding is that it hands the assistant more than just the component code. Have I got that right?**

Yes. According to its listing in the Claude marketplace, the Shadcn UI plugin is a Model Context Protocol (MCP) server that gives AI assistants access to four kinds of shadcn/ui material. Component source code is the first. The other three are demos, blocks, and metadata. In the listing's own words, the server works by "providing AI assistants with access to component source code, demos, blocks, and metadata."